**Side by side: a Google Cloud federation rule and the Python client that uses it**

Workload Identity Federation (WIF) has a configuration half in the Anthropic organization and a code half in the Google Cloud workload. Reading them together shows what each half is responsible for.

The federation rule names the issuer it trusts, the Anthropic service account it targets, a workspace, a scope and a token lifetime. Anthropic's example rule has these fields, with its `match` block left out here:

```json
{
  "name": "gcp-inference-worker",
  "issuer_id": "fdis_...",
  "target": {
    "type": "service_account",
    "service_account_id": "svac_..."
  },
  "workspace_id": "wrkspc_...",
  "oauth_scope": "workspace:developer",
  "token_lifetime_seconds": 600
}
```

The Anthropic Python SDK client takes a `WorkloadIdentityCredentials` object holding four IDs and a function that fetches a Google identity token:

```python
import os
import anthropic
import google.auth.transport.requests
import google.oauth2.id_token
from anthropic import WorkloadIdentityCredentials

AUDIENCE = "https://api.anthropic.com"

def fetch_google_identity_token() -> str:
    request = google.auth.transport.requests.Request()
    return google.oauth2.id_token.fetch_id_token(request, AUDIENCE)

client = anthropic.Anthropic(
    credentials=WorkloadIdentityCredentials(
        identity_token_provider=fetch_google_identity_token,
        federation_rule_id=os.environ["ANTHROPIC_FEDERATION_RULE_ID"],
        organization_id=os.environ["ANTHROPIC_ORGANIZATION_ID"],
        service_account_id=os.environ["ANTHROPIC_SERVICE_ACCOUNT_ID"],
        workspace_id=os.environ.get("ANTHROPIC_WORKSPACE_ID"),
    ),
)
```

Both listings contain `service_account_id` and `workspace_id`. The issuer ID, `oauth_scope` and `token_lifetime_seconds` appear only in the rule, while the organization ID, the rule ID and the token provider appear only in the client. The Google libraries `google.auth.transport.requests` and `google.oauth2.id_token` supply the identity token for the audience `https://api.anthropic.com`.

Once the client exists, a call such as `client.messages.create(model="claude-opus-5-6", max_tokens=1024, messages=[...])` needs nothing federation-specific. Teams using Claude Models on Google Cloud (Anthropic managed) skip this setup and authenticate with Google Cloud credentials.